**Why a TypeScript network-error branch may never run (Claude API)**

If network failures keep landing in the general branch of a TypeScript handler for the Claude API, the `instanceof` checks are probably out of order. The TypeScript SDK derives `APIConnectionError` from `APIError`, so a test for the parent placed earlier matches network errors too. The working sequence tests `Anthropic.NotFoundError` (404), then `Anthropic.RateLimitError` (429), then `Anthropic.APIConnectionError`, and finishes with `Anthropic.APIError`.

```typescript
// last two checks on the caught value err
if (err instanceof Anthropic.APIConnectionError) {
  // network
} else if (err instanceof Anthropic.APIError) {
  // remaining errors
}
```